# Worked Example: Blocking Artifact Reads in Claude Code

A developer wants Claude Code to stop the Artifact tool from reading artifacts, the pages that tool publishes on claude.ai.

**First attempt.** The developer keeps an existing setting:

```json
{
  "permissions": {
    "deny": ["WebFetch"]
  }
}
```

Before v2.1.268 this was enough, since a bare `WebFetch` deny rule blocked all artifact reads and a bare ask rule prompted before each. From v2.1.268 on, a bare rule (one with no `domain:` part) in deny or ask doesn't apply to Artifact tool reads, so this setting no longer stops them.

**Second attempt.** The developer names the host:

```json
{
  "permissions": {
    "deny": ["WebFetch(domain:claude.ai)"]
  }
}
```

Each artifact read is now denied, and the denial message names this rule. Any `domain:` rule covering `claude.ai` or the `*.claudeusercontent.com` content host works the same way, including `WebFetch(domain:*)`. Written as an ask rule, it prompts before each read instead of denying it.

**How the hostname is compared.** A `domain:` rule is matched against the hostname of the requested URL without regard to case. Claude Code drops a trailing `.` from the rule and from the hostname, so `example.com.` and `example.com` are one host. The `*` wildcard is supported, and it matches fetches in v2.1.172 or later.

**How wide a domain rule is.** A rule without a wildcard, such as `WebFetch(domain:example.com)`, covers that single host. `WebFetch(domain:*.example.com)` covers subdomains of any depth, such as `api.example.com` and `a.b.example.com`, and omits `example.com`. Anyone who wants to cover a domain together with its subdomains writes the two rules side by side.